**feature-risk-assessment: sharing outside the privileged loop**

The feature-risk-assessment skill in the product-legal plugin of Anthropic's claude-for-legal repository normally has Claude prepend a work-product header to each assessment. It makes one exception. If the document is going to be shared with anyone outside the privileged loop, for example posted to a broadly-shared ticket, Claude is told to drop the header only for that externally-facing copy. The privileged original is kept in the matter file.